Two sentences of release notes, not two pages: a requirement like that goes into the prompt when the model is Claude Opus 5. An instruction about length is the way to shape how much text the user sees. The setting that developers may be tempted to lower instead, `output_config.effort` in the Messages API, changes the amount of thinking on Claude Opus 5 and does not dependably trim the reply.